**Decision guide: should an advisor tool executor be nudged?**

In the Claude Messages API, the beta advisor tool lets an executor model ask a stronger advisor model for guidance. A nudge is a short user message reminding the executor to make that call, sent before assistant turn `NUDGE_TURN` if no call has happened. Answer these questions before adding one.

**Which model is the executor?** Leave Opus executors alone, since Anthropic's testing saw their pass rates dip slightly under the nudge. Claude Haiku 4.5 benefited, with pass rates up by about 7 percentage points. Sonnet pass rates did not measurably move, so a Sonnet nudge calls for care with timing.

**Does the system prompt already ask for restraint?** A line such as "reserve the advisor for genuine uncertainty" contradicts a reminder to call the advisor. In that case, omit the nudge altogether.

**Are some tasks trivial?** Because nudging makes advisor calls more frequent, very simple tasks can end up paying for a consultation they never needed. For traffic that blends easy and hard work, consider setting `NUDGE_TURN` to 3, which lets two-turn tasks finish first. Alternatively, send the nudge only when a task-complexity signal that the application already computes says it is warranted.

**When does the executor call unprompted?** Measure this first. An early reminder can provoke a call before the executor has read the problem or collected context, and that call may take the place of a better-timed one. If calls already happen reliably and typically begin at turn N, pick a `NUDGE_TURN` larger than N.